**Adding a remote MCP server to Claude Code, globally or with authentication**

To make a deployed remote streamable-HTTP MCP server global in Claude Code, the option to add is `--scope user`. When the server needs authentication, the option is `--header "Authorization: Bearer ..."`. Both are additions to one base command, where `<name>` stands for the server's name and `<url>` for its address:

```bash
claude mcp add --transport http <name> <url>
```

The command and both options are listed in `remote-http-scaffold.md`, part of the `build-mcp-server` skill of Anthropic's `mcp-server-dev` plugin.